**Claude Code in VS Code: timestamps and Manage plugins**

The Claude Code: Show Message Timestamps setting in VS Code turns off message timestamps, which started showing by default in Claude Code 2.1.290 (October 5, 2026). That version also extended the Manage plugins dialog in VS Code, adding a way to review and run a plugin marketplace's install or update command from there.